**Seeing both user-driven and autonomous Claude sessions**

Posture assessment and anomaly detection for Claude can draw on visibility into autonomous sessions as well as user-driven ones. Island supplies that visibility to security and compliance teams: which topics conversations cover, which tools, models, and skills are used, and where sensitive-data exposure or policy violations are detected, with that detection continuously enriched. Island's integration runs on the Claude Compliance API from Anthropic, which provides conversation and session content for Claude Enterprise and activity feed events for both Claude Enterprise and Claude Platform.